A row that came back with no explanation was the only sign of a refused delete before Claude Code v2.1.211. That release printed the reason on the row, with git's own error if removing the worktree had failed. It also unblocked a case that had always been rejected: a background session with a worktree that git had stopped recognizing could be deleted, though the directory stayed on disk and its path was reported. The screen showing these rows is agent view, which is in research preview.